**Migration checklist: keeping cache hits when an agent moves to message threads**

Your agent already calls the Claude Messages API with prompt caching, and you are switching it to message threads, a beta feature enabled by the `message-threads-2026-08-12` header. A thread keeps the conversation on the server for a short time, so each continue request carries only the new messages and the previous response `id`. Work through these items first.

1. **Keep your caching logic.** Holding the conversation and caching the prompt are separate jobs. A thread does only the first. Prompt caching behaves as it did without a thread, and breakpoint placement remains your decision.
2. **Repeat the top-level `cache_control` on every request.** The API puts it on the last cacheable block of that request's `messages`, so each turn reads the earlier conversation from the cache and writes itself in. It is a fixed field, so the value must match the create request.
3. **If you mark blocks by hand, mark every turn.** A breakpoint on the final block of `messages` writes the cache for that request. A request without one might still read part of the conversation from the cache, but caching each new turn takes a breakpoint each time.
4. **Settle long-lived breakpoints up front.** On the create request, those on `tools`, on `system`, or on a message block before the last keep working on all later turns. Once sent, a breakpoint can't be moved or removed, because a continue request can't resend an earlier message.

A continue request with the Python SDK, where `first` is the create response, sent with the same `model`, `cache_control` and `betas`:

```python
second = client.beta.messages.create(
    model="claude-opus-5-6",
    max_tokens=1024,
    cache_control={"type": "ephemeral"},
    messages=[{"role": "user", "content": "Now summarize the open tickets."}],
    thread={"type": "continue", "previous_message_id": first.id},
    betas=["message-threads-2026-08-12"],
)
```

Nothing is cached until the conversation, with `system` and `tools`, reaches the minimum cacheable length.